The head of an account support team watches her staff scramble through customer records before each call and fall behind on the emails they promised afterward. A customer quoted in Anthropic's article "More ways to work with Claude: Sheets, Whiteboards, and Interactive Connectors" described a setup for that routine using Claude and HubSpot. In that customer's words, "Live dashboards in Claude pull from HubSpot to show what matters for each call and which customers to reach out to next, and follow-up emails are drafted within 30 minutes of a call ending." The customer said this gives its CSMs, or customer success managers, the context to walk in prepared, and that work that used to take hours every week now runs in the background.